**My understanding is that the claude-for-legal case-brief skill produces a finished brief I can drop into my outline. Correct?**

No. The law-student plugin's case-brief skill has a hard rule it calls "don't brief it for me", based on the reasoning that "A brief you didn't write is a brief you won't remember." Every mode defaults to scaffolding your writing instead of doing it. What the skill produces is a template with questions, not a filled-in brief. You fill in each section, and the skill then reviews your work, pushes back and suggests what is missing.